Diego inherited a script that writes property descriptions for a real estate agency by calling Anthropic's Text Completions API. While tidying the code, he trimmed the prompt down to a bare instruction, and now each request returns an error.

The missing pieces are the turn markers, the strings that label who is speaking in the prompt text. According to the evaluation answers in the Claude Cookbook guide "Retrieval augmented generation" (July 2, 2024), a Text Completions API prompt lacking the `\n\nHuman:` and `\n\nAssistant:` turns results in an API error. Restoring both markers addresses that cause:

```
"\n\nHuman: Describe this two-bedroom apartment near the river.\n\nAssistant:"
```

Each marker begins with two newline characters, written `\n\n`. This rule concerns the prompt text of the Text Completions API.